**What is this `ant` command that my teammates keep typing when they test Claude requests?**

They're using Anthropic's `ant` CLI, a command-line tool that gives you access to the Claude API from a terminal. Each API resource appears as a subcommand, so a call to the Messages API begins with `ant messages create`.

The tool also handles work on both sides of a request. It formats output, filters responses down to the parts you ask for, and accepts input from files written in either YAML or JSON. A request that your team keeps in a file can therefore stay in whichever of those two formats they prefer.